**Token-based access in Claude Tag and what it is called**

Some targets are reached by Claude Tag with a token rather than a stored key. They come in three kinds: gateways, cloud roles, and authorization servers. Anyone reading the federated access pages for Claude Tag, or working in the matching console screens, will find each such target labeled with the term **connection**.